At the end of each day, Viktor closes every window on his workstation. On Monday he left Claude following up on an infrastructure pull request. On Tuesday he brought the conversation back and expected the follow-up to come with it:

```
claude --continue
```

The conversation returned, but Claude was no longer tending the pull request.

This is how a watch behaves in Claude Code. A watch is Claude's ongoing work on a pull request, started after `/ship`'s review or by typing `/steward`, and it doesn't outlive the process that ran it. Closing the terminal ended that process. `claude --continue` restores the conversation without the watch, and the `Stopped watching` line gives the reason `a watch doesn't carry over when a session is resumed`.

To get the follow-up going again, Viktor types the command that the `Stopped watching` line gives, if it gives one.